**How to wrap text editor tool edits with a backup and a check (Python)**

When Claude edits files through the text editor tool (`str_replace_based_edit_tool`), your application performs the actual file operations. Two small helpers can surround each edit, one running before it and one after.

**Step 1: Copy the file first.** Build a backup system that duplicates a file before Claude is allowed to change it. This matters most for important or production code. Choose a `backup_dir` that sits outside every directory Claude can edit.

```python
def backup_file(file_path, backup_dir):
    """Create a backup of a file before editing."""
    # Keep backup_dir outside the directories that Claude can edit
    backup_name = f"{uuid.uuid4()}-{os.path.basename(file_path)}"
    if os.path.exists(file_path):
        return shutil.copy(file_path, os.path.join(backup_dir, backup_name))
    return None
```

Each copy gets a unique name made from a UUID, a hyphen and the original base name. The function returns the result of `shutil.copy` when the file exists and `None` when there is nothing to copy.

**Step 2: Apply the command** that Claude requested, such as `str_replace` or `insert`.

**Step 3: Verify the outcome.** Run your tests, or otherwise check that the code behaves as expected. A syntax check is one such check for Python files:

```python
def verify_changes(file_path):
    """Run tests or checks after making changes."""
    try:
        # For Python files, check for syntax errors
        if file_path.endswith(".py"):
            with open(file_path, "rb") as f:
                ast.parse(f.read(), file_path)
            return "Syntax check passed"
        return "No checks defined for this file type"
    except (OSError, SyntaxError, ValueError) as e:
        return f"Verification failed: {e}"
```

Paths ending in `.py` are read in binary mode and parsed with `ast.parse`. Any other file yields "No checks defined for this file type". An `OSError`, `SyntaxError` or `ValueError` becomes a "Verification failed" message containing the exception text.